**Q: I came across something called BoldTrail BackOffice while browsing Claude add-ons. What is it, exactly?**

BoldTrail BackOffice is a plugin listed in the Claude marketplace on claude.com, and it is aimed at real estate work. Its listing presents it as a way to simplify real estate transactions and automate back-office tasks, and describes it as "built for faster, smarter workflow." That phrase is the listing's own description of the product. The page has an "Add to Claude" link, which opens in a new tab, followed by a list of the plugin's tools, such as `create_transaction`, `create_signature_package` and `apply_commission_plan`.